**Choosing how Cloud Run admits requests to Claude apps gateway**

Under Domain Restricted Sharing, or when you'd rather not maintain an `allUsers` binding, disable Cloud Run's invoker check for Claude apps gateway with `--no-invoker-iam-check`. Some organizations forbid that. In that case, give `allUsers` the `run.invoker` role by deploying with `--allow-unauthenticated`. Both routes open the service to requests without a GCP token, which the gateway requires because it runs its own OIDC sign-in. In both cases, restricting the service to the corporate network depends on leaving `--ingress` set.